**Sending Claude Code debug logs to a chosen file**

To collect debug logs from Claude Code in one exact location, such as `/tmp/claude-debug.log`, give the path at launch. Doing so turns debug mode on by itself, and the path overrides `CLAUDE_CODE_DEBUG_LOGS_DIR` if that is also set. The CLI flag is `--debug-file <path>`, and a complete command reads `claude --debug-file /tmp/claude-debug.log`.